# Exceeding macOS length limits in Claude Code

Shortening a path list and removing git worktrees you no longer use are examples of the fixes Claude Code names when something exceeds what macOS allows. Which fix applies is stated in the error text, so read it and do what it says. The errors to watch for are these:

```
one path in the sandbox's rules is longer than macOS accepts
too long for macOS, which limits their total size
```